Strict tool use is a Claude API feature, enabled per tool through the `strict` property, that makes tool names and inputs follow your tool definitions.

```json
"strict": true
```

All tools accept the property except four: `mcp_toolset` (the MCP connector), `computer_toolset_20260801` (computer use), `browser_toolset_20260801` (browser use) and the wait tool, `wait_20261101`. A further limit applies to user-defined tools: one that sets `strict: true` can't list a code execution caller in its `allowed_callers` array.